An amateur astronomy app needs its assistant to look up tonight's comet news, read observatory pages, run orbit calculations and call the app's own slow telescope-booking function. The developer also wants lookups limited to a handful of observatory sites, and has been filtering URLs by hand.

Claude Models on Google Cloud (Anthropic managed), the Anthropic-run Claude API reached through a Google Cloud project, supports all of this without a beta label. The web search tool and web fetch tool handle lookups and page reading, and dynamic filtering works with both. Web domain restrictions address the site limit. The code execution tool suits the calculations, and the booking function becomes a custom tool, with async tools included.

Bash, text editor, computer use, browser use, memory and tool search are also available with no beta label. The advisor tool is in beta. Each tool's page states model support under **Availability**.